To keep a report's numbers from depending on conversation context that has been compressed, S&P Global's single-company earnings preview skill has Claude reload its saved research before doing any arithmetic. Each intermediate file in `/tmp/earnings-preview/` is printed again with a bash command such as the one below, and derived metrics are computed only from what those files hold.

```bash
cat /tmp/earnings-preview/segments.csv
```

This step, marked "MANDATORY — DO NOT SKIP", is Phase 6 ("Verification & Calculations") of `earnings-preview-single`, found in the S&P Global partner-built plugin of the anthropics/financial-services repository.